**Surely `Get*` and `List*` on Claude Platform on AWS only return names and IDs, not the actual data another team stored?**

They return the data too. A principal holding `AnthropicReadOnlyAccess`, `AnthropicInferenceAccess` or `AnthropicLimitedAccess` gets both wildcards, and with them can read every API resource except those under Safety Cases. That includes all content in every workspace:

- file contents
- skill contents
- batch results
- session conversation history
- memory store contents

For example, `GetFile` authorizes downloading file bytes as well as metadata, and `GetBatchInference` authorizes downloading batch results. To limit what a principal can read, replace the managed policy with a custom IAM policy that lists only the actions the principal needs.